The maintainer of a documentation site keeps reusable agent instructions in the same GitHub project as the pages. Midway through a run she pushes an updated set and notices that the running agent has not picked up the new one.

In Claude Managed Agents (beta), mounting a repository as a `github_repository` session resource, which clones it into the session container, also loads any skills stored in the repository's root `.claude/skills` directory. Discovery happens once per session, from the repository state checked out at session start. A skill pushed later is not part of that state.

So she should keep the skills under `.claude/skills` at the repository root, push them, and then create a new session whose checkout contains them. This loading works in cloud sandboxes only, so a self-hosted sandbox does not get skills this way.